**Q: I send Claude Opus 5.6 a bare user message with no system prompt at all, yet it talked about how quickly it can produce text. Where would it get that from?**

It comes from the API. On Claude Opus 5.6 requests, the API adds a short note to the system prompt that states the model's approximate writing speed. Leaving the system prompt out doesn't prevent this, because the model receives the note whether or not you supply a prompt of your own.

The purpose is time estimation: Claude Opus 5.6 uses the speed figure to give rough estimates of how long work will take. There is no request parameter that disables the note, so plan on it being present.